**Q: I trade credit and mostly want to know whether a bond looks rich or cheap. Does the LSEG plugin in Anthropic's financial-services repo cover that?**

It does, through the `/analyze-bond-rv` command of the LSEG Financial Analytics Plugin. That command analyzes bond relative value with spread decomposition and scenario stress testing. The domain knowledge for this work sits in the plugin's `bond-relative-value` skill, which covers spread frameworks, the spread measures G-spread, Z-spread and OAS (option-adjusted spread), and rich-cheap analysis. The command draws on LSEG financial data and analytics.